**Q: After my browser finishes loading a page for Claude, must I reply with a screenshot or the page contents?**

Neither is required. For the `navigate` member of the browser use tool (`browser_toolset_20260801`), a successful result is a short acknowledgment in a `text` block. If the navigation changed the tab's URL or title, add a `browser_state` block, the content block in which your application reports tab details such as titles and URLs.

Only `screenshot` and `zoom` must return an `image` block. You may still attach one to the `navigate` result, typically a capture taken after the load, so that Claude gets the outcome without a separate `screenshot` call.

Tab titles and URLs come from the page, so treat what you report in `browser_state` as untrusted input.